**Are MCP prompts only static text, or can they involve the tools and data my server has?**

They can involve both. A prompt in the Model Context Protocol is a reusable template that the user invokes, and it can be context-aware: it may reference the resources (read-only data) and tools (functions the model calls) that are available, combining them into a comprehensive workflow.

As an illustration, a "Plan a vacation" prompt could tell the model to work with a calendar resource such as `calendar://events/2027-06` and a tool such as `searchFlights`. Referencing tools and resources doesn't change who starts things, though. The user still has to invoke the prompt explicitly.